**Streaming started fine with a 200, then Claude sent an error partway through. What do I catch? We're mostly C#, with some Python and TypeScript.**

That is an error event in a stream, and in C# it arrives as `AnthropicSseException`. C# splits the cases across classes: `AnthropicApiException` covers every error response, `AnthropicSseException` covers stream error events, and `AnthropicServiceException` covers both together. Choose `AnthropicServiceException` if you want one handler for the two.

Python doesn't separate them, because `APIStatusError` catches a stream error event as well as every error response. In TypeScript, catch `APIError` for the stream error event.

The Claude SDK doesn't retry an error in a stream, so your handler decides what happens next. A connection that drops in mid-stream is a different failure with its own exception.